**Which plugin-dev skill answers configuration questions**

Suppose a user building a Claude Code plugin wants its behavior to be configurable, or raises phrases such as "per-project plugin settings", "plugin state files", ".local.md files" or "read YAML frontmatter". The same goes for "plugin settings", "store plugin configuration" and "user-configurable plugin". All of these requests point to one skill in Anthropic's plugin-dev toolkit, because they are the cases listed in the description field of `plugin-settings`.